**Who deals with bad behavior in MCP community spaces? I'd like to help with that side of things, but I have no interest in merging code.**

That is the job of the Community Moderator, a role defined in SEP-2148, "MCP Contributor Ladder" (created 2026-01-15). Community Moderators in the Model Context Protocol project handle code of conduct (CoC) enforcement and community health. Their privileges are moderation rights on community platforms and incident handling.

It is a parallel track, separate from the Maintainer route. Two things are required: Member status and an appointment. Member is the role for established, active contributors and has a minimum of 2-3 months of meaningful contributions. SEP-2148 is Final, so it records the accepted design and omits later changes.